**Guru's MCP Server has verification built in, correct?**

Correct, going by Guru's listing in the Claude marketplace. It describes the Guru MCP Server, the integration that connects Anthropic's Claude to a company's knowledge, as having "built-in verification and lineage." So verification is one of two built-in features named, with lineage as the other. Guru ties both to trust: it claims that with them, the server makes it easy for Claude to "deliver answers you can trust across every workflow." The listing names these two features without explaining how either works, and the statement about trustworthy answers is Guru's own claim.